# How Claude Desktop sizes a conversation behind an LLM gateway

A model's context window limits how many tokens a request can hold, and long conversations eventually approach it. In Claude Desktop, sessions in the Claude tab and the Code tab handle this through compaction. The session makes a single request in which the model is asked to summarize everything so far, and the conversation then carries on from that summary.

When Claude Desktop reaches its models through an LLM gateway, compaction depends on three gateway behaviors. The gateway has to stream responses, return the provider's `usage` object, and forward errors without changing them.

The gateway also hides one piece of information: the session has no way to read the model's real context window from the provider. It works with an assumed window instead, derived from the model ID and the entry that the user selected in the model picker.

| Picker entry | Model ID | Assumed window |
| - | - | - |
| Standard | Recognized as having a native 1M context window | 1M tokens |
| Standard | Any other ID without `behavesAs`, unrecognized IDs included | 200K tokens |
| **1M context window**, or the single entry from `prefer1m` or `modelPrefer1mContext` | Any ID | 1M tokens |

`behavesAs` is a setting on an `inferenceModels` entry that maps an unrecognized model ID to a Claude model, and entries that set it fall outside the 200K row.

The first row depends on the app version. Claude Desktop releases earlier than 2.19675.0 assume 200K tokens on the standard entry for every model, even one with a native 1M window.